`assume_role` and Amazon Bedrock application inference profiles are the two methods for splitting Claude apps gateway's Bedrock spend in AWS's own billing data. The first attributes cost per developer and the second per team, and both can be used together. They are needed because the gateway, by default, signs each Bedrock request with its own principal: the task role on ECS or the IRSA role on EKS. AWS therefore records the spend of all Claude Code developers under a single IAM principal.